**`platform_workspace_user_profile_attached`**

`platform_workspace_user_profile_attached` is an activity type returned by the Claude Compliance API endpoint `GET /v1/compliance/activities`. It records that a user profile was attached to a workspace. The attachment has a consequence for traffic: inference requests served by that workspace must name the attached profile. Passing the type in the `activity_types[]` filter narrows the feed to these attachments.

```
GET /v1/compliance/activities?activity_types[]=platform_workspace_user_profile_attached
```